The setup process of Anthropic's On-Call Kit, which places Claude in a team's incident channel, runs in five phases in the kit's fictional web-shop example. Numbered from zero, they are Phase 0 Discover, Phase 1 Mine, Phase 2 Interview, Phase 3 Validate and Phase 4 Install. For that invented checkout on-call, the total human time across all five phases is given as about 2 hours.